Priyanka, a Windows administrator, returns to Claude Code after some months away and updates it. She remembers pressing Ctrl+E when Claude asked to run a PowerShell command, which brought up a description of what the command would do. Now she can't find that shortcut and wonders whether her configuration broke.

Her memory is accurate, but it describes older releases. Before v2.1.257, Claude Code had a keybinding action named `confirm:toggleExplanation`, bound to `Ctrl+E` by default, that showed a model-generated explanation of the command on Bash and PowerShell permission prompts. It is not among the current actions of the `Confirmation` context, the keybinding group for permission and confirmation dialogs, so her `~/.claude/keybindings.json` is not at fault. The explanation shortcut she recalls applied only to versions earlier than v2.1.257.